# Decision Guide: Which Claude.ai Technique Fits Your Content Job?

Marketing teams using Claude.ai have several ways to shape content for different channels. The situation determines which one to reach for.

**You have one finished piece and several channels to fill.**
Ask Claude to repurpose it. A whitepaper, presentation or blog post can become multiple formats, each adapted to its platform and audience, with no need to restart the writing per channel. You remain responsible for the core ideas and strategy; Claude shifts the format and tone while your message and brand voice hold steady.

**A draft in front of you needs to sound like your company.**
Upload examples. Two or three pieces that represent the style are the recommended amount, for instance last quarter's emails that performed well. From them Claude learns the voice and reproduces their tone, structure and patterns of phrasing.

**You repurpose content regularly.**
Set up a Project, a Claude feature that keeps reference material in Project Knowledge alongside project instructions. A Project called "Content Production" could hold brand guidelines, past examples and platform best practices in Project Knowledge. Its instructions describe how to maintain the brand voice, such as "casual but expert, specific not generic." Each repurposing task done there is faster and more on-brand.

**You haven't settled on how provocative a piece should be.**
Request strategic variations. Claude can produce clearly different takes on the same content, spanning consensus-building to thought-provoking. Asking for a safe, a debatable and a contrarian version of a thread gives you three approaches to test before choosing.

| Situation | Technique |
|---|---|
| One piece, many platforms | Repurposing request |
| Draft needs the brand voice | Upload 2-3 examples |
| Ongoing work | Project with knowledge and instructions |
| Angle undecided | Multiple variations |